The basic interactive command template in Anthropic's plugin-dev command-development skill is a Claude Code slash command with four steps. "Gather Configuration" uses the AskUserQuestion tool, with each question's header, text, options and any multiSelect setting written out in the command's Markdown. "Process Answers" acts on the replies, "Generate Configuration" creates a file, and "Confirm and Next Steps" confirms it was created and guides the user onward. Its second question reads:

```markdown
**Question 2 - Environment strategy:**
- header: "Environments"
- question: "How many environments do you need?"
- options:
  - Single (Just production)
  - Standard (Dev, Staging, Production)
  - Complete (Dev, QA, Staging, Production)
```